**Q: I never know how to start these calls. Will the Common Room weekly brief point me to something I can open with?**

It is designed to. The partner-built Common Room plugin has a weekly-prep-brief skill, and its briefing guide tells Claude to flag three kinds of news prominently at the top of the brief: recent company funding, a product milestone, or strong community advocacy. The guide attaches the note "(use as opener)" to this group, so these items are meant as material for starting the conversation. They are the last entry in the guide's Week Overview Priorities list, which also includes churn risk, open critical support tickets and expansion signals.